**Added the financial services marketplace in Cowork. Do I install everything, and does order matter?**

Order matters for the first one, and you don't need everything. Browse the financial services plugins in your marketplace and install the financial analysis plugin before any other. It's the core of the set and provides the shared tools and data connectors that the remaining plugins use. After that, pick only the add-ons that match your workflow: investment banking for CIMs and merger models, equity research for earnings updates and coverage reports, or private equity for deal screening and IC memos. An equity analyst, for example, would install financial analysis and then equity research.